**Q: Our team renamed a few fields in a tool description last night. Is it safe to deploy that to users who have saved Claude Fable 5.2 conversations?**

Deploy it to new conversations only. Claude Fable 5.2 runs a prefix check on requests, and a request that fails it gets a 400 error. A stored conversation can fail that check if you resume it after changing `system`, `tools`, or one of its earlier messages, and your tool description edit is a change to `tools`.

The same rule covers adding or removing lines in the system prompt and editing the notes and rules your agents carry. Leave saved conversations on the setup they started with, and apply the new wording when a fresh conversation begins.